Dele manages both the help content and the phone channel for a small fintech support desk, and he wants to know if adding the team's support platform to Claude would touch either of his areas. The platform is Lorikeet, and its plugin in the Claude marketplace on claude.com lists tools for both. For articles and scrapers it names four tools:

```
list_articles
get_article
list_scrapers
get_scraper
```

For phone numbers it names two:

```
list_phone_numbers
search_available_phone_numbers
```

The Lorikeet plugin also lists `whoami` and `get_brand`, which are the first two entries in its tool list. Dele notices that articles and scrapers each come as a `list_` and `get_` pair, while phone numbers pair a `list_` tool with a `search_` tool. The listing shows these eight tools by name only.